What a contracts team actually signs is evidence that its description of its own standards cannot supply alone. Seeing those signed positions is the purpose of collecting real agreements and templates during setup of Anthropic's commercial-legal plugin. On that reasoning, the plugin's cold-start-interview skill describes one stage as the most important in the whole interview: Part 4, the seed documents.